# Which Delete Skill request fits your platform?

Delete Skill, in the Claude API's beta reference, has example requests for four platforms. All four send `DELETE` to a URL ending in `/v1/skills/{skill_id}`. The base URL and the credentials differ, so choose by where you reach Claude.

**You call the Claude API directly.** Use `api.anthropic.com` with your API key as a bearer token.

```bash
curl https://api.anthropic.com/v1/skills/$SKILL_ID \
    -X DELETE \
    -H 'anthropic-version: 2026-10-21' \
    -H "Authorization: Bearer $ANTHROPIC_API_KEY"
```

**You use Claude Platform on AWS.** Sign the request with AWS SigV4, and send the session token and the workspace ID as headers.

```bash
curl https://aws-external-anthropic.$AWS_REGION.api.aws/v1/skills/$SKILL_ID \
    -X DELETE \
    -H 'anthropic-version: 2026-10-21' \
    --aws-sigv4 "aws:amz:$AWS_REGION:aws-external-anthropic" \
    --user "$AWS_ACCESS_KEY_ID:$AWS_SECRET_ACCESS_KEY" \
    -H "x-amz-security-token: $AWS_SESSION_TOKEN" \
    -H "anthropic-workspace-id: $ANTHROPIC_AWS_WORKSPACE_ID"
```

**You use Google Cloud (Anthropic managed).** The project and workspace belong in the URL, and the bearer token comes from gcloud.

```bash
curl https://claude.googleapis.com/v1/projects/$ANTHROPIC_GOOGLE_CLOUD_PROJECT/locations/global/workspaces/$ANTHROPIC_GOOGLE_CLOUD_WORKSPACE_ID/invoke/v1/skills/$SKILL_ID \
    -X DELETE \
    -H 'anthropic-version: 2026-10-21' \
    -H "Authorization: Bearer $(gcloud auth application-default print-access-token)"
```

**You use Microsoft Foundry.** Your resource name starts the hostname, and the key travels in an `api-key` header.

```bash
curl https://$ANTHROPIC_FOUNDRY_RESOURCE.services.ai.azure.com/anthropic/v1/skills/$SKILL_ID \
    -X DELETE \
    -H 'anthropic-version: 2026-10-21' \
    -H "api-key: $ANTHROPIC_FOUNDRY_API_KEY"
```

The `anthropic-version: 2026-10-21` header is identical in every case. The workspace appears as a header on AWS and as a path segment on Google Cloud, and the direct Claude API and Foundry requests above do not name one.